A biostatistician at a drug developer wants to try machine learning on trial data, but her analysis tools will not accommodate it. A colleague in genomics waits for data to be processed in batches before he can continue.

Anthropic's Code Modernization Playbook describes both problems in healthcare and pharma. It says statistical computing systems running SAS or proprietary languages often lack the flexibility to incorporate modern AI/ML capabilities, which could potentially accelerate drug candidate identification or improve trial outcome predictions. It adds that researchers frequently meet constraints reflecting outdated technical limitations, such as batch processing requirements for genomic data that contemporary systems can handle in real time. The playbook notes that speed to market can influence both patient outcomes and revenue potential measured in billions.